Customers at Yuki's tea shop keep arriving with the same wrong idea about one of her products, and simply telling them the right answer rarely changes their minds. She would like an AI assistant to help her explain it, but she is unsure whether it grasps why people get confused in the first place.

A reasoning check tests exactly that. Yuki picks the common misconception, from a domain she knows well, and asks Claude or another AI assistant to work through it. She then reads the reply with one question in mind: did it address the actual confusion, or did it just restate the correct fact? Since she hears the misconception daily, she can tell the difference at once. Writing down what she notices gives her evidence of how the assistant handles this kind of reasoning.